**Zoho Books in the quarterly mode of tax-season-organizer**

The tax-season-organizer skill in Anthropic's Small Business plugin assembles its Zoho Books quarterly figure from document lists, because the connector has no report endpoints. It uses `list_invoices` for January 1 through the quarter end with `response_option=3`, which gives the summed `total`, and `list_expenses` for the same range summed on `total`. Income minus expenses is the net figure, labelled an invoiced-and-recorded estimate, not a P&L (profit and loss statement), and the accountant confirms basis. `get_organization` supplies `country_code`, `currency_code` and `fiscal_year_start_month` for the skill's Step 0 country check and the year-to-date dates.